`tool_use` blocks from Claude's computer use toolset (`computer_toolset_20260801`) are requests addressed to the developer's application, because Claude has no direct connection to the sandbox. The application handles them in a fixed sequence. First it receives Claude's tool use requests. Next it translates them into actions in the computing environment. It then captures the results, such as screenshots and command outputs. Finally it returns those results to Claude as `tool_result` blocks in the next Claude API request.